A game studio unhooked its Amazon S3 bucket from the last workspace of its level-design helper. A cron job has polled for weeks, waiting for the bucket's status to change so that cleanup can continue.

The job would wait forever. With customer-owned storage under Enterprise Frontier Safeguards (EFS), a beta feature of Claude Platform, a bucket's status becomes `draining` after the final detach, meaning that no workspace uses it now but one did. No timer ends that state. Only two actions do:

- attaching the bucket to a workspace again, or
- deleting its External Storage, which is Anthropic's record of the bucket.

Since the studio is finished with the bucket, its next move in the Admin API is the delete, once its preconditions are met. The bucket and Anthropic's access stay until that delete finishes.